A payments startup wants a month-end chart of how much its engineers used Claude Code in September, and the engineer assigned to it expects one call with a start and an end date. The Claude Code Analytics API, part of the Admin API, works one day at a time. Its endpoint `/v1/organizations/usage_report/claude_code` needs a `starting_at` string, written as a UTC date in YYYY-MM-DD format, and the response covers only that date. A month's chart therefore comes from a loop over the days:

```bash
for day in $(seq -w 1 30); do
  curl "https://api.anthropic.com/v1/organizations/usage_report/claude_code?starting_at=2025-09-$day" \
    -H "anthropic-version: 2026-10-21" \
    -H "x-api-key: $ANTHROPIC_ADMIN_KEY"
done
```

Days are cut in UTC, not in the office's time zone. Admin API credentials are required, and keys scoped to a single workspace don't work. On Claude Platform on AWS, the Console's **Usage** page shows this data instead.